# Shared files and project files in the Anthropic TypeScript SDK ecosystem tests

The ecosystem tests in the anthropics/anthropic-sdk-typescript repository install `@anthropic-ai/sdk` from an `npm pack` tarball into small projects and run them against `mock-server.mjs`, a local mock server. Since the purpose is to see what users actually get under different runtimes, module systems, TypeScript configs, package managers and bundlers, the common checks are written once and each project adds what is particular to it.

| Location | Contents |
|---|---|
| `shared/cases.ts` | The SDK calls every project runs; they throw on failure and use only web-standard globals |
| `shared/type-tests.ts` | The `@ts-expect-error` checks every project compiles |
| A project's own files | Registration of the cases with its test runner or harness, plus project-specific material such as module resolution, runtime-specific uploads or extra compiler flags |

The two shared files reach a project in different ways. The cases arrive through an import from `./shared/cases`. The type tests are covered by adding the project's `shared` directory to the tsconfig `include`. Projects also type-check with `skipLibCheck: false`, so the types the SDK publishes are checked along with the project's code.

How `./shared/` comes to exist depends on how the project is used. In a normal run, the runner copies `shared/` into the project's temp copy under that name. Inside the project directories of the repository, the directory is git-ignored, so a developer working on a project in place has to copy or symlink it there.